Long figures on chart labels can be shortened by suffix: B at an absolute value of 1e9 or more, M at 1e6 or more, K at 1e3 or more, each with one decimal, and whole numbers below that. Currency gets the same treatment with a leading `$`, percentages use `f'{val:.1f}%'`, and an unrecognized type simply yields `str(val)`. Anthropic's Data Analyst plugin packages these rules in its data-visualization skill as the function `format_number(val, format_type='number')`.

```python
format_number(2500000)              # '2.5M'
format_number(4200, 'currency')     # '$4.2K'
format_number(12.34, 'percent')     # '12.3%'
format_number(850)                  # '850'
```